**Querying and reading rate limits in the Admin API after a version upgrade**

Requests and responses use different spellings for the rate-limit group type in Claude API version `2026-10-21`. The Admin API's organization and workspace rate-limit list endpoints keep taking `group_type` as a query parameter, so that part of a request needs no edit. Code that parses the result does need one, because the value now sits at `group.type`, with `group_type` gone from the body. The response to setting a workspace's rate limits has the same rename.